In the variance-analysis skill of Anthropic's finance plugin, price/volume decomposition starts from the total variance, which is the actual figure minus the budget or the prior figure. The mix effect is treated as the residual interaction term, or it is allocated proportionally. The skill's verification step adds the volume effect and the price effect, and that check holds when mix is embedded in the price and volume terms.

```
Total Variance = Actual - Budget (or Prior)
Mix Effect     = Residual (interaction term), or allocated proportionally
Verification:  Volume Effect + Price Effect = Total Variance
               (when mix is embedded in the price/volume terms)
```